**Shared fetch settings with a one-request exception**

Imagine a service whose Claude API calls all share some `RequestInit` settings, except for one call that needs something different. The Anthropic TypeScript SDK handles this without a second client and without a replacement `fetch` function. Put the common settings on the client when you construct it, then supply the differing ones while making that particular request, because request-specific values win over client values. At both levels the object is called `fetchOptions`.

```typescript
const client = new Anthropic({
  fetchOptions: {
    // `RequestInit` options
  }
});
```